**Cleaning up after the MCP server quickstart**

Finishing the "Build your first MCP server for Claude" quickstart leaves two things behind: a running `node server.mjs` process and a server entry named `quickstart` in Claude Code's local config. Stop the process with `Ctrl+C` in its terminal. The entry was saved for the `mcp-quickstart` project folder, so remove it from inside that folder. You'll know it is gone when Claude Code confirms with `Removed MCP server "quickstart" from local config`, which is the reply to this command:

```bash
claude mcp remove quickstart
```